**Worked example: inheriting a Meta account with the PaidSync plugin**

Suppose a marketer has just taken over a Meta ad account and uses Claude with PaidSync, a marketplace plugin that connects Claude to the user's own ad accounts. The plugin's skills are each meant for a certain kind of request. This example matches her first requests to them.

**Request 1: "I'm taking over this Meta account. Give it a health check."** Taking over a Meta account is one of the stated uses of `meta-ads-audit`, along with a health check and a Meta or Facebook Ads audit. Among the things it examines are the account status, the pixel compared against reported results, attribution windows, structure, delivery and placements.

**Request 2: "One campaign has 0 impressions and an ad was disapproved."** Both symptoms fall under `campaign-check`. The same skill would fit if the campaign were not spending, the account were suspended or a payment had failed. It also handles a check before launch, and it applies on any platform, so she could use it for accounts outside Meta.

**Request 3: "Why are results sliding as frequency climbs?"** This is a question for `creative-fatigue-scan`, which begins by reading Meta's own fatigue flag and rankings. She could follow up by asking which Meta ads are tired or what creative to brief next, since the skill covers those questions about creative fatigue too.

**Request 4: a change to the account.** If any of these findings points toward an edit, her approval comes first. PaidSync instructs Claude to make a change to an account only once the user has said yes.